**Which permission policy MCP tools get when none is set**

`always_ask` is the policy that applies to an MCP server's tools when a Terraform configuration for a Claude Managed Agents agent sets none. This differs from `agent_toolset_20260401` and from `custom` tools on the same `anthropic_beta_agent` resource, both of which default to `always_allow`. To choose another server-wide policy with the Anthropic Terraform provider, set `tools.mcp_toolset.default_config.permission_policy`, the default permission policy for tools from that server.

```terraform
mcp_toolset = {
  mcp_server_name = "my_server"
  default_config  = { permission_policy = { always_allow = {} } }
}
```